Tokens are arriving at last for a bike-shop repair estimator, all of them from `auth.claude.com`. Its developer now wants to manage the records that represent each shop and to send Claude requests that the shop pays for. Since every step so far used that host, he points the new calls there too.

They belong somewhere else. In Claude Platform OAuth, a beta service whose endpoints can change, `auth.claude.com` hosts the approval page and the pushed authorization request, token and revocation endpoints. Two kinds of request go to the Claude API at `https://api.anthropic.com`: those about user profiles (the records in his organization that represent customers) and those that bill a customer. His back end therefore needs two hosts configured, one for authorization and one for the Claude API.